A subtitle-translation service moves every failed Claude API job into a holding pile, and each morning someone resubmits all of them by hand. Some succeed on the second attempt, and others fail identically every time.

The HTTP status tells the queue which jobs deserve automatic resubmission. Three errors are retryable: 500 `api_error`, which reflects an Anthropic service issue; 529 `overloaded_error`, meaning the API is temporarily overloaded; and 429 `rate_limit_error`. The 429 has an exception: when it comes from a spend cap, it is not retryable.

Statuses 400, 401, 402, 403, 404 and 413 are not retryable. They describe a bad request, a bad key, a billing problem, a missing permission, an unknown endpoint or model, and an oversized request. Those jobs stay in the holding pile until someone fixes the cause, while the retryable ones go back into the queue.